**Checking before I design my sync job: a `PluginShare` in the Claude API has no ID, and I can only read it. Correct?**

Correct on both points. A `PluginShare` object stands for one share that the owner of a member-owned Plugin has given. Shares carry no ID of their own, so your job has no share ID to store or match on. They are also read-only in this API, so you can retrieve them there but cannot change them. To retrieve them, call List Plugin Shares with the ID of the Plugin they belong to:

```
GET /v1/organizations/plugins/{plugin_id}/shares
```

The ID in that path identifies the Plugin, and each `PluginShare` that comes back describes a single share of it.